**Worked Example: A Slow Application and the MongoDB (Self-Managed MCP) Plugin**

Suppose a developer has moved an application from a SQL database to MongoDB and finds that some pages load slowly. The developer has added MongoDB (Self-Managed MCP), a Claude marketplace plugin whose skills each address one area of MongoDB work. Three of those skills bear on the problem.

*First request.* The developer points to one query and asks, "Why is this query slow?" That wording appears among the examples in the description of mongodb-query-optimizer, the skill for query optimization and indexing. The description restricts the skill to cases in which the user asks for optimization or performance, and this question qualifies. A follow-up such as "How do I index this?" is another of its listed examples, as is "How do I optimize this query?".

*Second request.* The developer suspects that the data model was copied too directly from the old tables and asks for a review. The mongodb-schema-design skill fits, since it deals in schema patterns and anti-patterns. Migrating from SQL, reviewing schemas and troubleshooting performance issues caused by schema problems are all stated uses, alongside designing data models.

*Third request.* Attention turns to the code that sets up the database client. The mongodb-connection skill optimizes client connection configuration, with pools, timeouts and patterns as its named concerns. It applies to any supported driver language.

The three requests concern three separate layers: the individual query and its indexes, the schema, and the client connection.